Developers who build on Zoom Realtime Media Streams (RTMS) have to write their own reconnection logic, because RTMS does not reconnect automatically. Two timings matter here, per the zoom-rtms skill from the partner-built Zoom plugin in anthropics/knowledge-work-plugins: around 60 seconds for signaling, which stayed the same, and 65 seconds for the media socket, up from 35. The longer figure is the media keep-alive tolerance increase from the March 2026 protocol changes.